**Worked example: asking for a finished mark with the Logo Generator plugin**

Suppose the owner of a small bakery has added Logo Generator, a plugin from the Claude marketplace, to Claude. She already has a name for the business and has chosen a palette, the group of colors she wants the brand to use. She gives Claude both and says that she wants a finished vector brand mark.

Her request matches one of the two components that come with the plugin. That component, brand-mark-drawing-megascenes, carries this instruction: "Use when the person wants a finished vector brand mark: create the finished file with MegaScenes and give them its file link." The instruction sets a condition and then names two actions. The condition is met because the owner asked for a finished vector mark. The first action is to create the finished file with MegaScenes, and the second is to hand her the link to that file.

The plugin's other component is Logo Generator Megascenes, which connects to megascenes.com.

What the owner should expect follows from how the plugin is described in the marketplace, as a brand mark studio. From her brand name and palette it draws a vector symbol and a wordmark, the latter being the bakery's name set as a piece of lettering. These are saved in her MegaScenes library, and the instruction calls for Claude to give her the file link.